**Briefing in Questions and Answers: Haloo Trademark Clearance**

This briefing covers Haloo Trademark Clearance, a Claude marketplace listing for searching trademark records for conflicts with a proposed mark. Statements about Haloo's performance and output are the listing's own claims.

**Is it a knockout search?**
No. The listing sets Haloo apart from a knockout search and calls what it performs a deep, full clearance search.

**What is it based on?**
Examiner methodology is named as the basis on which Haloo is built, and real-world trademark outcomes as what it was trained on.

**How much data does it look through, and how?**
The listing puts the scale at hundreds of millions of records across live global trademark registries. It says that 62 retrieval algorithms identify conflicts that are identical, phonetic, visual, conceptual or related.

**What does a search return?**
Two deliverables are described for every search. The first is a ranked retrieval set, meaning the retrieved records placed in order, with conflict scores. The second is a clearance memorandum.

**What is in the memorandum, and can it be changed?**
The memorandum is editable. Its listed contents are a stoplight risk assessment, key citations and jurisdiction-specific legal analysis.

**Which tools does it give Claude?**
There are two, named `get_clearance_report` and `search_trademark`.